A category buyer at a kitchenware seller wants every product ranked on a ratio, and also wants to know how closely traffic and sales track each other. Both requests involve arithmetic over many listings or whole series. The `performance-insights` skill of the merchant agent, in Anthropic's anthropics/commerce-agents repository, sends this kind of question to the `run_analysis` tool when that tool is present. The skill gives three examples: how closely two metrics track each other, a segment's share week by week, and a ranking on a ratio. Once the tool has answered, the agent is to quote its findings rather than recompute them. If the buyer's deployment includes `run_analysis`, the ranking and the tracking result in the reply should therefore be the ones that the tool returned.